**Do Inference hooks screen every attachment automatically once enforcement is on?**

Not automatically, and not every one. File screening has its own switch, **Check files**, which is in beta and off by default. When a Claude Enterprise organization turns it on, Anthropic sends the AI security server a file frame (a verdict request about a file) for each file that a file check covers, then waits for the verdict. A file check doesn't cover every upload.

Turning **Check files** off has side effects. **Send file content**, which adds the whole file to the frame, turns off with it, and your file size limit no longer applies. If you later turn **Check files** back on, **Send file content** stays off until you turn it on again.